**The `incompleteContentBlock` event (beta, Anthropic TypeScript SDK)**

`incompleteContentBlock` is a `MessageStream` event that exists on beta streams only. It applies with `resumption` enabled and the `resumption-2026-10-08` beta. Under those conditions, a content block that was cut off fires `incompleteContentBlock` in place of the usual `contentBlock` event, which marks a block that is done streaming. The handler receives a `BetaIncompleteContentBlock`, and the block moves from the message's `content` to its `incomplete_content`.

```ts
.on('incompleteContentBlock', (content: BetaIncompleteContentBlock) => …)
```